**Q: Our customer's portal can execute the DPA automatically once I consent. Nobody physically signs, so the dpa-review skill's signing check doesn't apply, does it?**

It does apply. The `dpa-review` skill in the privacy-legal plugin of Anthropic's claude-for-legal repository treats reviewing a Data Processing Agreement (DPA) as research. It treats signing the DPA, or instructing someone to countersign on the company's behalf, as the consequential act, and it places a gate before that act.

The gate is not limited to putting a signature on the document. It also covers returning an executed version, consenting to automatic execution on a counterparty platform, and instructing a signatory to execute. Consenting in a customer's portal matches the second of those, so the gate comes first.